An accountant receives a client's close packet and, before reading anything else, wants to be sure which currency the figures are in. A bare dollar sign would leave that open. For a Xero ledger, the month-end-prep skill in Anthropic's Small Business plugin tells Claude to write every amount in the packet with the organisation's currency code and never with `$`. An amount looks like `AUD 12,400`, and the Step 2 count of bank lines not yet matched looks like this:

```
Unreconciled bank lines:   14 lines, AUD 6,240 across 2 accounts
```

The code comes from the organisation's base currency, which `get_organisation_info` returns when the business context does not already carry it. The rule itself lives in the plugin's `shared/currency-and-locale.md`.